**Can I archive a Claude API memory store for a few months and unarchive it when the project restarts?**

No, archiving a memory store is permanent and can't be reversed. That matters for your plan, because an archived store can't be attached to new Managed Agents sessions, so it won't be usable when the project picks up again.

To check a store's state, look at `archived_at` on the `BetaManagedAgentsMemoryStore` object. It holds the time of archiving as an RFC 3339 timestamp, or `null` for a store that has never been archived. Memory stores, the workspace-scoped containers for agent memories, are in beta in the Claude API.